# The New Relic Connector for Claude: An Overview

The New Relic connector is an integration listed in the Claude marketplace that links Claude to a New Relic account. Its listing summarizes its purpose in one line: "Query observability data, triage incidents, and analyze telemetry in Claude." Once the two are connected, a user investigates production systems by writing in plain English, and Claude works from the live observability data that New Relic holds.

## Two routes to a query

Queries against New Relic data are written in NRQL, New Relic's query language. The connector supports two ways of working with it. A person who already knows NRQL can run a query directly. A person who prefers ordinary language can ask a question and let Claude turn it into NRQL.

The tool that runs a query is `execute_nrql_query`. A utility tool named `convert_time_period_to_epoch_ms` accompanies it and, as the name indicates, converts a time period into epoch milliseconds. Two further tools produce reports: `generate_alert_insights_report` covers alert insights, and `generate_user_impact_report` covers user impact.

## Limits on access

Two limits define what Claude can reach through the connector. First, the connector is read-only, so Claude retrieves and analyzes New Relic data without changing it. Second, visibility follows the connected New Relic user: Claude sees only the accounts and data that this user can access. An account that the user cannot open in New Relic is also out of view for Claude.